Manual fixes to a design that an AI agent has produced need a place where a person can make them. For one Claude marketplace plugin, that place is part of the product: its listing states, "Every design opens in a built-in editor for manual fixes." The sentence covers all designs, not a subset, and it describes the CoDesign plugin.